**The banner "This site is blocked by your organization's policy"**

Seeing "This site is blocked by your organization's policy" in the built-in browser pane of Claude Desktop on third-party (3P) means the user has opened a site that is closed to Claude. The user was able to reach it by typing its address, but Claude has no tools on that page. Some content may be absent under the `block` value, which permits frames only from the page's own site and from sites on the allowed list. The behavior comes from the site policy, `builtinBrowserDefaultDomainPolicy`, which limits Claude while leaving the user free to open the page.